# Code Review: A Python Classifier for Claude Code Errors

A teammate submitted a Python function that labels Claude Code error text:

```python
def classify(msg):
    if "timed out" in msg.lower() or "URL" in msg or "https" in msg:
        return "network"
    return "authentication"
```

**Comment 1: AWS timeouts are mislabeled.** Claude Code's error reference files `Timed out after 60s waiting for AWS`, `AWS default-chain credential resolve timed out` and `A request to AWS timed out. Check your network and proxy settings, then try again.` under authentication.

**Comment 2: `URL` and `https` are poor signals.** `This server's URL is missing or not a valid URL, so sign-in can't start` and `Refusing to send credentials to non-https token endpoint` are authentication errors, alongside `Issuer mismatch in authorization response (RFC 9207)` and `Stopped an OAuth request`.

**Comment 3: real network errors fall through.** `Unable to connect to API` matches nothing, and neither does `INVALID_PURPOSE`, which can appear in parentheses after that message or during setup or `/login`. Five connection messages, each followed by an error code in parentheses, are missed too.

The revision matches known text and leaves everything else unlabeled:

```python
NETWORK = (
    "Unable to connect to API", "INVALID_PURPOSE",
    "Connection refused —", "Can't reach the API server —",
    "No internet route —", "Couldn't connect through your proxy",
    "Connection dropped",
)
AUTHENTICATION = (
    "AWS default-chain credential resolve timed out",
    "Timed out after 60s waiting for AWS",
    "A request to AWS timed out.",
    "Issuer mismatch in authorization response (RFC 9207)",
    "Stopped an OAuth request",
    "Refusing to send credentials to non-https token endpoint",
    "This server's URL is missing or not a valid URL",
)

def classify(msg):
    if any(s in msg for s in AUTHENTICATION):
        return "authentication"
    if any(s in msg for s in NETWORK):
        return "network"
    return "unknown"
```

The `unknown` result is needed because these lists cover only some of Claude Code's messages.